An eval's runner script and input files may sit somewhere other than its results directory, so sizing a commit means looking in more than one place. For a Claude app eval, find those files wherever they live and add their file count and bytes to the totals for `.claude/hillclimb/<flow>/`. Take that directory's totals two ways, including the `traces/` transcripts and excluding them. The claude-api skill's `/claude-api build-eval` workflow does this counting before it asks the user whether and how to commit.